# The browser viewer inside the `ant` CLI

`ant` is the official command-line interface for the Claude Platform, and its code lives in the GitHub repository anthropics/anthropic-cli. One of its commands, `ant beta:sessions connect --web`, serves a viewer that runs in the browser. That viewer is a single file, `internal/sessions/web/viewer/viewer.html.gz`.

## Where the file comes from

The file is a prebuilt build of the Console session viewer. The repository vendors it, which means that it keeps a finished copy of something built elsewhere, and it treats that copy as an opaque artifact. A reader who searches anthropics/anthropic-cli for the viewer's source code will not find it, because the source is not part of the repository. The file is stored gzipped and is embedded into the `ant` binary as-is.

## How the viewer and the CLI process fit together

The viewer depends on the `ant` process that serves it, and it expects three things from that process: the injected config, the SSE (server-sent events) frames, and the send bodies. Taken together, these make up a wire protocol, the agreed format for what passes between the viewer and the CLI. Two Go files in the directory above the viewer implement it:

| Part of the wire protocol | Implemented in |
|---|---|
| Injected config | `internal/sessions/web/server.go` |
| Send bodies | `internal/sessions/web/server.go` |
| SSE frames | `internal/sessions/web/hub.go` |

The result is a split in what the repository shows. The browser side of `ant beta:sessions connect --web` is present only as a compressed, prebuilt file, while the process side of the protocol is implemented in `server.go` and `hub.go`.